`aws-sdk-core` (Ruby) and `aws/aws-sdk-php` (PHP) are AWS SDK packages installed together with the Anthropic SDK when a project uses Claude Platform on AWS, the Anthropic-operated service on AWS infrastructure. Each language's install command lists the Anthropic package first and the AWS package second.

```bash
gem install anthropic aws-sdk-core                     # Ruby
composer require anthropic-ai/sdk aws/aws-sdk-php      # PHP
```